**Is there a Hubstaff plugin for Claude?**

Yes. Hubstaff has a listing in the Claude marketplace at claude.com/marketplace/plugins/hubstaff, where it carries the tagline "AI-ready workforce insights". The page offers an "Add to Claude" link, which opens in a new tab, for adding it to Claude. What the listing describes is the Hubstaff MCP server, which it says enables AI tools to understand and work with workforce data in real time. Five tools are named on the page, among them list_organizations and call_endpoint.